Tomás manages an architecture practice with fourteen staff. Just after he set up a shared Claude account for the office, a partner asked him a plain question: when employees type project notes into it, who is in charge of that material, the practice or the AI company?

The practice is. Tomás created a Claude for Work account, meaning an account on the Team or Enterprise plan. Under Anthropic's Commercial Terms of Service, a commercial customer that creates such an account is the "Controller" of the data submitted by its Users. Being Controller means that the practice decides who belongs to its team, instructs Anthropic on how submitted data can be used, and may access and export that data. Anthropic takes the other role, "Processor". This answer holds for the commercial account; consumer plans such as Claude Free, Pro and Max are covered separately.